`anthropic_workspace`, `anthropic_beta_workspace`, `anthropic_external_key`, `anthropic_telemetry_destination`, `anthropic_beta_telemetry_destination`, `anthropic_compliance_settings`, and the `anthropic_models` data source are usable with the Anthropic Terraform provider on both Claude Platform on AWS and Claude Models on Google Cloud (Anthropic managed), in addition to Managed Agents resources. The `beta_` types among them call a beta API. Two further data sources, `anthropic_rate_limits` and `anthropic_workspace_rate_limits`, are listed for Google Cloud and absent from the AWS list.